An editor at a cookbook publisher has an agent check recipes against a house style file that sits in the agent's sandbox. A bare file path says little about what the file is for, so she has been explaining it by hand each time.

Claude Managed Agents on Amazon Bedrock lets that explanation accompany the path. In the beta Create Session request (`POST /anthropic/v1/sessions`), a `sandbox_path` resource, which points to something the sandbox already holds, accepts two optional text fields. `description` says what the path holds, in up to 1024 characters. `instructions` says how the agent should use it, in up to 4096 characters. The model receives both as context.

```json
{
  "type": "sandbox_path",
  "path": "/srv/style/house-style.md",
  "description": "House style rules for recipes.",
  "instructions": "Check measurements and headings against these rules."
}
```

The session's agent must have the `read` tool enabled.